**If I tell Claude Tag "never merge to main," am I covered?**

*I put it in the Slack task as a hard rule, in capitals. That blocks the action, right?*

It doesn't. A constraint in a Claude Tag task steers Claude, but it does not restrict Claude from performing a specific action. Everything you type to Claude lands in its working context, and content there can be forgotten or overridden. Calling it a hard rule leaves it in that same context. For any action Claude must not take, put the enforcement outside the conversation, using controls such as repository permissions, branch protection rules and required checks. Written constraints are still worth including as guidance, particularly when a mistake would be costly to undo.